**New-workspace order for a limited AWS KMS key**

The new-workspace order applies when an AWS KMS key for Anthropic CMEK (customer-managed encryption key) has a policy naming the workspaces allowed to use it. It has four steps:

1. Create the workspace, leaving the key off.
2. Copy the compartment ID, the identifier that the policy lists for that workspace.
3. Put the ID into the key policy.
4. Attach the key.

The order follows from one rule: the policy must contain a workspace's compartment ID ahead of key attachment.